**Q: Compaction just compresses the history, so nothing is really lost, correct?**

Incorrect: compaction is lossy. The `compact_20260112` context edit on the Claude API (beta `compact-2026-01-12`) replaces older turns with a model-written summary, which keeps the substance but drops verbatim detail.

A Claude Cookbook probe from March 20, 2026 checked one summary for six details. All 3 high-level facts central to the task survived: the C. elegans median lifespan, killifish as the shortest-lived vertebrate, and the Drosophila ortholog percentage. None of the 3 obscure specifics did; these were single values from appendix table cells in files the agent had read.

If your bloat is mostly tool output that can be fetched again, tool-result clearing, which drops old results so the agent can re-call the tool, is cheaper and lossless.